The mabl plugin is an entry in the Claude marketplace on claude.com. It is the MCP server for mabl, and its listing summarizes its use in one line: "Author, run, edit, and analyze end-to-end tests." The marketplace page carries an "Add to Claude" link and a list of the tools that the server provides, such as create_mabl_test and analyze_mabl_failure.